**`claude_data_certified_queries_enabled`**

Within a `ClaudeOrganizationSettingsUpdated` activity, the update `claude_data_certified_queries_enabled` reports that the Claude Data certified queries setting was changed for the organization. This setting lets members mark queries as trusted for Claude to reuse. Anthropic's Compliance API returns the activity from `GET /v1/compliance/activities`, and the update's `current_value` and `previous_value` are optional booleans that may be null.

```json
{
  "type": "claude_data_certified_queries_enabled",
  "current_value": true,
  "previous_value": false
}
```